Graham, a data analyst at a credit union, has been told to produce a monthly scorecard for the tool that lets Claude answer staff questions from procedure documents. He has an empty spreadsheet and needs to choose the columns.

The tool is a Retrieval Augmented Generation (RAG) system, and Anthropic's Claude Cookbook RAG guide (July 2, 2024) offers a set of five metrics that he can adopt:

- average precision
- average recall
- average F1 score
- average Mean Reciprocal Rank (MRR)
- end-to-end accuracy

The guide reports the first four as decimals and end-to-end accuracy as a percentage. It uses all five to compare its improved pipeline against a basic RAG pipeline. They belong to an evaluation suite that measures the retrieval pipeline and end-to-end performance independently, and that is meant to mirror a production evaluation system.